Staleness, in Claude Platform's eval health checklist, is the risk that gold answers (the reference answers an eval scores against) have fallen behind reality. It applies when cases reference live facts such as prices, dates, API responses or library versions. For those cases the auditor asks when the gold answers were last verified. Without a known answer, the key may be outdated, and a response that is correct now gets marked wrong.